**When the file lives in your own Drive**

Omar, a sales operations specialist, asks Claude in his team's Slack channel to build a forecast. One input is a spreadsheet in his own Drive, which he connected to his claude.ai account. He has been downloading it and pasting rows into the thread.

Claude Tag can use his personal connector for that part of the work. A shared channel session uses only the Claude Tag connectors an admin applied, which hold service-account credentials, so the connectors on Omar's claude.ai account aren't part of it. When a task he hands Claude needs something only his connectors can reach, Claude asks him before it starts.

Once Omar allows it, that work runs with his permissions and is recorded under his name. Claude uses his connectors only for his own tasks.